**Seeing why an auto-connect attempt failed**

A connector builder debugging Enterprise Managed Auth can view the failing step, the requests Claude sent, the responses it got back, and the identity assertion's claims in decoded form, all from inside Claude. The assertion is the JWT exchanged at the authorization server for an access token. In a Team or Enterprise organization, these details come from the auto-connect setup by clicking **Test connection** under **Connection status**.